`replayed` is set to `True` on stream events that carry repeated output in the Anthropic Python SDK's `client.beta.messages.stream()`. It applies with `resumption` enabled and the `resumption-2026-10-08` beta, where a response can be cut off mid-block. Resuming such a turn makes the response repeat that block's output. The `.text_stream` iterator skips the replayed events, while a loop over events can check the flag.

```python
for event in stream:
    if event.type == "text" and not event.replayed:
        print(event.text, end="", flush=True)
```